**Which characters Claude Code names in a header error**

A curly quote, a zero-width space or a byte-order mark gets identified by name when Claude Code explains why it blocked a request header value, because these are well-known typographic or invisible characters. A character outside that familiar group is not named. For those, the description in the invalid request header value message says only `a non-ASCII character`.